A staff engineer expected her scan report to break the codebase into components, but it describes the whole repository as a single unit. The Claude Security plugin for Claude Code explains this through `coverage.inventoryFallback`. When that field is set, the partition proposed by the inventory, which divides the tree into components, was not used. The whole tree was read as one component instead of the matrix, which the report spec calls "complete, but coarser." One of three reasons is recorded. `"incomplete-partition"` means the inventory's answer would have credited coverage it never named, such as a skip of the whole target or nothing but paths climbing out of the tree, with rejections listed in `coverage.inventoryRejected`. `"inventory-failed"` means it did not answer. `"empty-partition"` means it answered with nothing. The Coverage section of `CLAUDE-SECURITY-RESULTS.md` gives her the reason.